Subagents that grind Python for 30 iterations and return confident wrong answers are the predicted result when a session writes its own solver prompt and drops the first two paragraphs; a pattern holding for n≤10 can still fail at n=100. Only the prompt can prevent this, because the Agent tool hands subagents every tool and cannot restrict them. The required text bans Bash, Python, WebSearch, Read, Write and anything that runs code or fetches data, but exempts StructuredOutput-style return calls:

```
The restriction is on tools that DO work, not tools that REPORT work.
```

This is the verbatim "NO COMPUTATION" prompt of Anthropic's math-olympiad skill (anthropics/claude-plugins-official).